Reading a million cached tokens costs $0.20 on Claude Fable 5.2 and also $0.20 on Claude Opus 5.6, even though their base input prices are $8 and $4. Different prompt caching read percentages explain the match. Fable 5.2 uses 2.5%, as do Fable 5.1, Mythos 5.2, and Mythos 5.1. Opus 5.6 uses 5%, as do Opus 5.5, Sonnet 5.6, and Sonnet 5.5. Claude Opus 4.6 uses 10% of its $5 base, which gives $0.50.